An analyst has written the argument for owning a stock, along with what could go wrong, and finds the pages are solid text. She wants to know which visuals should support the case. The initiating-coverage report template, part of the equity-research plugin in Anthropic's anthropics/financial-services repository, assigns three charts to the Investment Thesis & Risks pages, pages 3-5, and names a chart type for each.

Chart 4 shows TAM (total addressable market) growth and opportunity as a stacked area chart. Chart 5 is a competitive positioning matrix, drawn as a 2×2 grid with bubbles. Chart 6 traces the margin expansion pathway, and here she may use either a waterfall or a line chart. Following the template's rule on placement, she embeds each one within the text of those three pages rather than grouping them on a separate page.